Code that needs to know what kind of project it has received from the Claude Compliance API should check `is_coordinated`, the boolean that separates projects of remote sessions from projects of chats. Parsing the identifier is the wrong way to find out. Both `claude_proj_` and `chan_` appear as prefixes, and the value is meant to be treated as opaque and matched only as a complete string. That identifier is the project's `id` field.